Staging works and production does not, for a solar-installer quoting assistant that calls Claude from Azure. The only difference anyone can find is that staging got a freshly created Microsoft app entry while production borrowed one that already existed.

Workload Identity Federation needs an app registration in the Microsoft Entra tenant to represent the Claude API audience, and that registration controls the token version. With `api.requestedAccessTokenVersion: 2`, Entra issues v2.0 tokens. An existing registration that leaves `requestedAccessTokenVersion` unset produces v1.0 tokens instead.

The check is to decode a sample production token and read its `ver` claim. A value of `1.0` means a v1.0 token. Four things then differ from the v2.0 setup: the issuer URL, the **Token issuer** choice in the Claude Console's **Connect workload** wizard, the `aud` value, and the claim holding the caller's client ID (`appid` instead of `azp`).